**The `event:` and `data:` lines of a Claude stream**

`event:` and `data:` are the two lines that make up each server-sent event (SSE) in a Claude Messages API stream. The `event:` line gives the named event type, and the `data:` line holds the JSON associated with that event. In the event below, which closes the content block at index 0, the type appears on the first line and again in the `type` field of the JSON.

```sse
event: content_block_stop
data: {"type": "content_block_stop", "index": 0}
```